Daniel maintains a script that makes Claude call a function on every request. It ran fine until he changed the model name to try Claude Sonnet 5.5, and now each request fails with a 400 error although nothing else changed.

The cause is forced `tool_choice`. This parameter of Claude tool use controls how Claude calls tools, and two of its values force a call: `{"type": "tool"}` requires a particular tool, and `{"type": "any"}` requires one of the provided tools. Claude Haiku 5.5 (`claude-haiku-5-5`) accepts both. Claude Opus 5.5, Claude Sonnet 5.5, and Claude Fable 5.1 reject both with a 400.

Daniel can return to `claude-haiku-5-5` to keep forcing calls. To stay on Claude Sonnet 5.5, he can switch to `{"type": "auto"}` with an instruction naming the tool, add `"strict": true` to the tool definition, or use structured outputs (`output_config.format`).